**Writing a policy for a role that only needs to read the Compliance API Activity Feed on Claude Platform on AWS. Which action goes in it?**

Grant this one to the IAM principal that signs the request:

```
aws-external-anthropic:ListComplianceActivities
```

It's the action required for `GET /v1/compliance/activities`, the call that returns the Activity Feed, including the `anthropic_access` events that Access Transparency writes when someone at Anthropic views your data. On Claude Platform on AWS, requests are signed with AWS credentials rather than authenticated with a Compliance API key, which is why the permission lives in IAM. The Compliance API also has to be on for the organization before the feed can be read.